**Questions new users ask about Claude's Message Batches API**

*How long will I wait?* The Message Batches API processes Messages API requests asynchronously, as a group called a batch. Most batches are finished within 1 hour. The maximum is 24 hours, so a downstream job should tolerate the longer figure even though the shorter one is typical.

*Can batched requests include images or tools?* Yes. Most Messages API features work in a batch, including vision, tools and caching.

*Can I stream the output of a batched request?* No. A request inside a batch can't set `stream`. Three other settings are also excluded: `speed`, `fallbacks` and `max_tokens: 0`.

*Do all tool features carry over?* Async tools do not. A batch request can't use the wait tool, and it can't put `status` on a `tool_result`.

*One of my results has the type `"expired"`. What now?* Resubmit that request. The result's `custom_id`, the label you attached at submission, tells you which request it was.

*My Python result handler fails with a syntax error on `match`. Why?* Handlers for the Anthropic Python SDK often branch like this:

```python
for result in client.messages.batches.results(message_batch.id):
    match result.result.type:
        case "canceled":
            print(f"[{result.custom_id}] Canceled")
        case "expired":
            print(f"[{result.custom_id}] Expired - resubmit")
```

The `match/case` statement needs Python 3.10 or later. On an earlier interpreter, write the same branches as an `if/elif` chain that compares `result.result.type` with each string.